A topologist plans to email one file from a finished run to a collaborator abroad, leaving the many worker files behind. Will the proof break at a step that points to a file the collaborator never received?

The `/math-proof:siege` skill of the math-proof Claude Code plugin is written so that it should not. Its FINALIZE BRIEF tells the judge, the sub-agent producing the final document, that `proof.md` is read on its own by a referee who cannot open any other file in the directory. The judge must therefore never cite run files in it: `r*_q*`, `extra_q*`, `*.answer.md`, the verify report, notes or scripts. Every argument the proof relies on must be written out in full in `proof.md`, rewritten from the worker files if needed.